**Q: I've integrated plenty of OAuth providers, so I assume Anthropic pings my backend when someone disconnects my app from their Claude account. Where do I register for that?**

There is nothing to register: Anthropic doesn't notify your app when a sign-in connection ends. In Sign in with Claude, which is in beta, a sign-in connection is the lasting link made when a user signs in and approves offline access, and it lets your app get new ID tokens without another sign-in.

What your app sees is an `invalid_grant` error the next time it tries to refresh, because the refresh token stops working as soon as the connection ends. Put your handling in the refresh path: on `invalid_grant`, treat the user as signed out and send them to sign in again with offline access.